Nursing students who use a flashcard generator sometimes ask for cards on drug toxicity and get nothing back, because Claude declined the request. The developer wants them to receive cards anyway, without having to rephrase.

Fallback on the Claude API fits this goal. After a refusal, which is a response with `stop_reason` set to `refusal`, fallback sends the same request to another model. It works because each model has its own safeguards, so a different one can usually answer what the first declined.

Two cautions apply. "Usually" is not "always", so the app still needs a message for the case where no answer arrives. Also, the cards now come from the fallback model, which might be less capable than the first choice. The retry can be set up as server-side fallback (beta), client-side fallback in the SDK (beta), or custom retry code.